**Is Claude supposed to check the answer keys?**

Yes. The `k12-lesson-plan-creation` skill in anthropics/k12-teacher-skills tells Claude to verify every computation by working it. That covers answer keys, worked examples, and any quantitative chain the lesson builds on, such as an energy pyramid's levels, a ratio table's entries or a coin total. Each must produce the numbers the materials state.

Two related rules govern the notes written for teachers. Those notes read as finished sentences, and a predicted error, meaning a mistake the plan expects from students, names one specific wrong answer a real student would produce.